An engineer estimating the throughput of a service built on the Claude API needs two maximums: the count of calls allowed in a minute and the count of tokens allowed in a minute. Each usage tier (a level of limits assigned to the organization) has both values. They are abbreviated RPM, for requests per minute, and TPM, for tokens per minute, and together they are the tier's rate limits.